Workers that you start yourself exchange files with an agent through the working directory, the folder in which the agent keeps its files. In self-hosted Claude Managed Agents with this setup, order matters: copy the inputs into the directory first, and send the message second. Afterward, read the agent's output from the same directory. No API serves the working directory.